**Troubleshooting denials and delays with Inference hooks**

These entries apply to Claude Enterprise organizations running an AI security server, the HTTPS service that Inference hooks call for an allow or deny verdict on each governed request.

**Blocked users ask what they did wrong.**
Look at the `deny_reason` your server returns, because that text is what the end user sees when a request is blocked. An internal scanner code gives them nothing to act on. Rewrite it as an instruction, naming for example the type of content that has to be removed.

**The block message stops mid-sentence.**
`deny_reason` is truncated at 500 characters. Shorten the text so that the whole instruction fits inside that limit.

**A denial in the Activity Feed can't be traced to your own records.**
Anthropic logs every denial as an `inference_hooks_request_denied` compliance activity, and the link back to your system is the `reference_id` on it, which is the value your server returned. If your verdict records lack that value, the join has nothing to match. Start saving `reference_id` alongside every verdict you return.

**An archive-only server makes requests feel slow.**
An archiving server returns `{"action": "allow"}` unconditionally and saves each frame, meaning the request payload Anthropic sends. Check whether yours writes to storage before it replies. Enforcement adds the server's round trip to each governed request, so storage work done ahead of the response lengthens the user's wait. Swap the steps: answer, then persist. Built this way, the server keeps its round trip out of the user's critical path while still serving as the push-based alternative to polling the Compliance API for transcripts.